The workspace is the unit that zero data retention (ZDR) for end customers applies to on three platforms: Claude Platform, Claude Platform on AWS, and Claude Models on Google Cloud (Anthropic managed). End customers are the customers of the company offering ZDR. For the models that the company's terms cover, requests can be divided accordingly: one workspace carries eligible end customers' requests with ZDR, and another carries requests from end customers who aren't eligible, with standard data retention.